`cc-plugin-agents-md` is a mod built into Claude Code, that is, one of Claude Code's own features implemented as a plugin of event handlers. It loads `AGENTS.md` as project instructions. The mod is on in every session apart from the ones that can't read `AGENTS.md`. To turn it off, disable it in `/plugin`, or choose which instruction files load.